Door locks and timers in an escape-room venue are driven by Python files, while the hint text lives in `.ini` files. The developer wants one readable line in the log after every edit Claude makes through the text editor tool (`str_replace_based_edit_tool`), which her application executes. This Python helper produces that line:

```python
import ast

def verify_changes(file_path):
    """Run tests or checks after making changes."""
    try:
        # For Python files, check for syntax errors
        if file_path.endswith(".py"):
            with open(file_path, "rb") as f:
                ast.parse(f.read(), file_path)
            return "Syntax check passed"
        return "No checks defined for this file type"
    except (OSError, SyntaxError, ValueError) as e:
        return f"Verification failed: {e}"
```

Three outcomes are possible. A path ending in `.py` is opened with `"rb"`, and a clean parse yields "Syntax check passed". Every other path, the hint files included, yields "No checks defined for this file type". An `OSError`, `SyntaxError` or `ValueError` yields "Verification failed: " followed by the exception text.